**Q: We list the same plugin marketplace in two policies with a different Ref in each. Which version does a person in both groups get, and what else gets merged in?**

Start from that person's highest-ranked permission policy that sets **Plugin marketplaces** in the Enterprise Admin Console for Claude Desktop 3P. If **Also include the organization’s marketplaces** is selected there, the user receives marketplaces in this order:

1. The marketplaces in that policy.
2. Those in each lower-ranked policy that also has the checkbox selected.
3. The organization-wide marketplaces.

A marketplace that appears in several of these lists takes its settings from the first list that contains it, even when the **Ref** differs. A lower-ranked policy with the checkbox cleared contributes nothing in this case.